# Memory in a Claude Desktop migration to Claude Enterprise

When Claude Desktop moves from a cloud provider (the setup called Claude (third-party)) to Claude Enterprise, memory depends on choices made by the admin, the user, and Anthropic.

The admin enables **Memory** and **Chat and Cowork unified** in **Organization settings > Capabilities** so that tasks can use each person's memory, and users switch memory on for themselves. The second toggle has side effects: Claude Desktop moves each user's local projects to their Claude account and can move their scheduled tasks in the Claude tab to the cloud.

Anthropic turns on the migration of memory, which copies earlier memory notes, separately for each organization. Where it's on, timing is tight. Migrated projects can begin moving to the user's account within minutes of the first launch of Claude Enterprise, and a project that moves while the user's memory is off leaves without its memory. Users whose memory isn't already on should therefore enable it at claude.ai in a browser first.

An admin can also prevent the copy. If memory was turned off with `mcp__memory` in `disabledBuiltinTools`, that entry must remain in the policy or profile, and one sent by a bootstrap server must be copied there. Claude likewise skips a computer whose Claude Code managed settings set `autoMemoryEnabled` to `false`. Both routes need Claude Desktop 20.24353.0 or later. To migrate memory after all, delete the `mcp__memory` entry and have users restart Claude (third-party) before the configuration change.

Being HIPAA-ready doesn't block the copy. With the migration of memory on, memory and project memory still land in Claude Enterprise on the same computer, and tasks there can send the notes to Anthropic. A project's memory in such an organization isn't moved to the user's Claude account later.